**Claude Code is a coding tool, so at a software company like Epic it's basically only engineers using it, right?**

No. Anthropic's customer Q&A with Epic, the healthcare technology company behind MyChart, reports that over half of Epic's Claude Code usage came from non-developers. When Anthropic's Jonathan Dahlberg asked about that figure, Seth Hain, Epic's SVP of R&D, said "The folks on the ground have the best ideas," and argued that this is why they need the opportunity to openly explore how AI works. He counted non-developers applying tools like Claude Code to their own workflows among the most exciting things he had seen.